**Q: Fifteen years in software, and my Claude prompt worked perfectly on everything I tried. Then real users arrived and it fell apart. What did I miss?**

You fell into a trap that catches engineers generally. It feels natural to write a prompt, try it once or a couple of times with your own inputs, and conclude that it looks good enough. In serious applications that habit often leads to problems in production.

The root cause is that you cannot predict all the ways users will interact with a prompt. Something that seems flawless in limited testing might fail completely under real-world usage patterns. An evaluation pipeline, which automatically scores the prompt on a variety of inputs, gives you objective performance data that a few self-chosen tests do not.